# Symptom guide: what is missing from a search-only Claude API agent?

An agent that declares only web search can find sources. The complaints below each point to an Anthropic-provided tool worth adding to its `tools` array.

**"It found the figures, but I need them compared and charted."** The question demands up-to-date information plus nontrivial computation, as in "compare this quarter's earnings across the top five cloud providers." Add code execution. Search supplies the data, and Claude writes Python to process, tabulate or visualize it. Expect a typical flow of search, then code, then possibly another search when the first pass reveals a gap. There is no client-side sandbox to look after, since the code runs server-side.

**"The detail I asked about is halfway down a long article."** A search snippet is too short to hold it. Add web fetch, which pulls the whole page so that Claude can cite particular passages. It helps with articles, documentation pages, specifications and similar long-form material.

**"It has no idea what we settled on last week."** Add the memory tool, which persists state across conversations. It suits any agent that must recall prior sessions, for instance a project assistant tracking earlier decisions or a support agent remembering a customer's previous issues.

An agent drawing all three complaints would declare the following, with memory placed in the same array as the rest:

```json
{
  "tools": [
    { "type": "web_search_20260209", "name": "web_search" },
    { "type": "code_execution_20260521", "name": "code_execution" },
    { "type": "web_fetch_20260209", "name": "web_fetch" },
    { "type": "memory_20250818", "name": "memory" }
  ]
}
```